The laptop in a food truck goes to sleep between lunch and dinner, and with it the program that answers the inventory agent's stock requests. On waking, the program listens only for new activity, and the restock list never gets finished.

In a Claude Managed Agents (beta) session with async tools, the agent can make tool calls while the client is away, and a call keeps waiting until it has a result. A client that skips earlier events when it reconnects leaves those calls unanswered, so it has to go back and answer them. Streams can drop, and the server can end one with no error after several minutes with no event. To recover safely, the program records each call's ID before starting it and its result before sending it, in storage that outlives the client. A second result has no effect on a call.